Diagnostic instructions offer two tabs, Helm and Docker Compose, and a cheese maker's developer uses neither. The components that let Claude read aging-cellar records went onto the cluster with plain `kubectl apply`.

For checking a Claude Enterprise MCP tunnel, installs made with Argo CD or `kubectl apply`, Kustomize included, follow the Helm instructions wherever their tool has none of its own, unless a step says otherwise. The connection check is therefore the Helm one:

```bash
kubectl -n mcp-tunnel get pods -l app.kubernetes.io/component=gateway
kubectl -n mcp-tunnel logs -l app.kubernetes.io/component=gateway -c tunnel-client --prefix --tail=-1 |
  grep -E "relay authenticated|at capacity"
```

Expect `2/2` under `READY` for each pod, route names in the `relay authenticated` lines, and no `at capacity` line. If the install has a name other than `mcp-tunnel`, put that name in its place.